Two things don't match on the screen of an engineer who runs a warehouse inventory assistant on Claude via Amazon Bedrock. Anthropic's guide to its enterprise safeguards describes a control one way, and Bedrock presents it another way. He wonders whether he misconfigured something and is about to file a bug against his own deployment script.

The mismatch may be expected. Enterprise Frontier Safeguards (EFS) on Amazon Bedrock is a beta feature, and while the beta lasts, certain controls and the way data is retained on Bedrock can differ from the description in Anthropic's EFS guide. The party to ask is AWS. He should send AWS the specific control or retention question and rely on its answer for the Bedrock deployment. AWS's setup guide, at https://docs.aws.amazon.com/bedrock/latest/userguide/anthropic-efs-enterprise-data-controls.html, is also the place to check how EFS is configured on Bedrock.